The ppt-template-creator skill in Anthropic's anthropics/financial-services repository gives generated PowerPoint skills a python-pptx pattern for filling a body placeholder. It finds the shape by `placeholder_format.idx`, takes its text frame, and clears every existing paragraph. The first item goes into `tf.paragraphs[0]`, and each later item gets a new paragraph from `tf.add_paragraph()`. `[CONTENT_IDX]` is filled in from the template analysis.

```python
for shape in slide.shapes:
    if hasattr(shape, 'placeholder_format'):
        idx = shape.placeholder_format.idx
        if idx == [CONTENT_IDX]:
            tf = shape.text_frame
            for para in tf.paragraphs:
                para.clear()

            content = [
                ("Section Header", 0),
                ("First bullet point", 1),
                ("Second bullet point", 1),
            ]

            tf.paragraphs[0].text = content[0][0]
            tf.paragraphs[0].level = content[0][1]
            for text, level in content[1:]:
                p = tf.add_paragraph()
                p.text = text
                p.level = level
```